**My Claude stream in Java started fine, went quiet for a while, then failed. Is there a limit on silence, and can I raise it?**

Yes to both. In the Anthropic Java SDK, a stream that has already started fails once 5 minutes pass with no data. To allow a longer gap, build a `Timeout` with a `read` duration and pass it as the `timeout` of the streaming request:

```java
Timeout.builder().read(Duration.ofMinutes(15)).build()
```

That value raises the no-data limit to 15 minutes, and `Duration.ZERO` in its place removes the limit. Check also whether you set a plain whole-request `timeout`, such as `Duration.ofSeconds(30)`, since that ends any stream that runs longer than the given duration.